# Review notes: credentials for a Compliance API job

A teammate at a Claude Enterprise organization proposed a job that reads chats through the Compliance API. The pull request committed a Compliance Access Key, the key type that Enterprise owners create in claude.ai, to a settings file. The key had been created with the scopes `read:compliance_user_data` and `delete:compliance_user_data`. The reviewer left four comments.

**The key is in the repository.** Compliance Access Keys deserve the same handling as production database credentials, and so do Console Admin API keys. Move this one to a secrets manager. Source control is ruled out, and SIEM forwarder configuration is too.

**The read scope is broad.** With `read:compliance_user_data`, the holder can read every chat, file, project and session transcript in each organization the key covers. That includes content the primary owner has never seen, so anyone with repository access gained that view.

**The delete scope is unnecessary.** The job only reads, while `delete:compliance_user_data` allows permanent deletion of chats, files, projects and code artifacts. A key's access is set when it is created, so make the replacement without that scope. Decide its coverage at the same time: a new key spans one organization unless it is created at admin.claude.com.

**The suggested fallback will not work.** The author offered to reuse the team's Claude API key (`sk-ant-api03-...`) or its Analytics API key. The first calls Claude models, the second serves the Claude Enterprise Analytics API, and the Compliance API works with neither.